**Q: I'm embedding `srt-proxy` in my own host process. How do I hand it the socket to accept on and its connection to the policy process?**

Open them first and pass them as inherited file descriptors. `srt-proxy`, the standalone proxy in Anthropic's Sandbox Runtime, is started by the host with every resource it needs already open.

- `--listen-fd <fd>` is a listening socket that the host bound, and the proxy accepts on it. It can be a unix socket in a directory only the host can reach, or a TCP socket.
- `--decider-fd <fd>` is a bidirectional stream, a socket, to the decider, the separate process that allows or denies requests.
- `--decider-in <fd>` and `--decider-out <fd>` give the same connection as a pair of pipes, decider-to-proxy and proxy-to-decider respectively.

Under Node, the two-stream form fails at start on pipes, so use a socket pair there or `--decider-fd`.